**`PermissionResultDeny` and `behavior: "deny"` in the Claude Agent SDK**

`PermissionResultDeny` in Python and `{ behavior: "deny", message }` in TypeScript are the deny results of `canUseTool` (`can_use_tool` in Python), the callback that answers Claude's tool approval requests. Returning one blocks the tool. The result should carry a message explaining why, because Claude sees that message and may try a different approach.

```python
return PermissionResultDeny(message="User rejected this action")
```

```typescript
return { behavior: "deny", message: "User rejected this action" };
```